The Canvas API and the Raw Data Pipe, the SDK-rendered and self-rendered video paths of the Zoom Video SDK on Windows, are set side by side in a comparison table in the partner-built Zoom plugin from Anthropic's knowledge-work-plugins repository. The table gives the Canvas API 3 lines of code, hardware-accelerated performance and professional quality, and recommends it for standard apps. It gives the Raw Data Pipe 50+ lines of code, CPU-bound performance and quality that depends on the implementation, and recommends it for advanced processing.